**`notes` is declared last but sometimes shows up first**

*Is this a bug? My JSON Schema for Claude structured outputs puts the optional `notes` property at the bottom, yet some responses open with it. A tool marked `strict: true` also gives me its arguments jumbled.*

Neither is a bug. With most schemas, an optional property, meaning one left out of `required`, is free to appear at any position in a JSON output, so declaring `notes` last doesn't keep it there. Strict tool use is looser still: the input Claude produces for a strict tool can list its properties in any order at all. The only ordering you get is for required properties in JSON outputs, which match the sequence in `properties`. Parse the JSON and fetch each value by its key.